The advisor tool pairs a cheaper driver model with a stronger model it can consult. The Claude Cookbook's cost eval on the Claude API (August 9, 2026) tested an Opus advisor with two drivers, Haiku and low-effort Sonnet. The advisor recovered some of the drivers' misses, but with no cheap signal to gate the consult on, the driver had to spot hard cases itself. Scores ranged from 7 to 9 out of 10 at about $0.050–$0.127 per task, which did not beat cached medium-effort Sonnet at 10/10 and about $0.050.